Agents, rule sets, skills and plugins are the pieces of infrastructure that MagicSchool, a K-12 AI platform, is creating to support AI help in its software development. Staff Data Scientist Chris Rohlfs described the effort as part of the company's AI Assisted Coding initiative. The aim, in his words, is "to enable and amplify" the tool he called integral to that initiative, which is Claude Code.